# Decision Guide: Should This Claude Application Use Prompt Caching?

Prompt caching lowers the cost and raises the speed of requests to Claude that resend the same content. An initial request stores the processed content in a cache, and follow-up requests containing exactly that content read the stored result instead of processing it again. The questions below apply to applications that call Claude through Google Cloud's Vertex AI.

**Does the application send identical content repeatedly?** Repetition is where caching is most valuable. Three kinds of content commonly repeat: tool schemas, system prompts and message histories.

**How stable is each piece?**

| Content | Fit for caching |
|---|---|
| Tool schemas that stay the same across many requests | Ideal |
| A system prompt that stays the same across many requests | Ideal |
| Message history that is sent again unchanged | Useful |
| Dynamic content that changes frequently | No benefit |

A support assistant that uses one fixed system prompt and one fixed set of tools for each request belongs in the first two rows. Text that your code regenerates differently for each call belongs in the last row, because a read requires an exact match.

**When should caching be added?** The Claude Academy course "Claude with Google Cloud's Vertex AI" recommends making it the default in your chat functions and doing so early in development. Its reasoning is that most applications reuse their tool schemas and system prompts from request to request, and that the cost and performance gains are significant once an application makes many requests with similar content.